**Q: My batch died partway through. If I run it again, do I end up with duplicate variant documents?**

You shouldn't, because the design-space-explore skill in Claude for Manufacturing makes generation idempotent, meaning a repeat run does not create second copies. Before creating a variant, Claude is told to look for an existing document with the same name and the same parameter values. Such a document may be left by a partial batch, a re-run, or a call that executed twice. If one exists, Claude reuses it and records it in the variant manifest as `reused_existing` with its reference. The skill forbids a second copy because two documents for one variant leave a manifest that cannot say which of them is authoritative.